# Why some plugin files vanished after a manifest edit

Priya keeps extra material for her Claude Code plugin in custom folders, and she pointed the manifest, `.claude-plugin/plugin.json`, at them. Her original skills still work alongside the new ones, but the files in `commands/` and `agents/` no longer load.

The three manifest keys behave differently in Claude Code:

* `skills`: the listed directories add to the default `skills/` scan.
* `commands`: Claude Code reads this key instead of scanning `commands/`.
* `agents`: this key replaces the `agents/` scan.

Skills are `SKILL.md` instruction files, commands are single Markdown files run by name, and agents are separate assistants Claude can delegate to. Setting `skills` left Priya's default folder in play, while setting the other two keys turned off their default scans. To restore those scans, she can remove the `commands` and `agents` keys and keep those files in the default folders.